A contractor named Tomás is wiring a Zoom virtual agent into a credit union's iOS app and is unsure when to attach his native hooks, since the web SDK may not have loaded when his script runs.

The iOS JS bridge pattern in the Zoom plugin, part of Anthropic's knowledge-work-plugins repository, handles timing in a Swift string called `exitHandlerScript`. The script waits for the `zoomCampaignSdk:ready` window event, checks that `window.zoomCampaignSdk` exists, and only then assigns `window.zoomCampaignSdk.native`. That object holds an `exitHandler` and a `commonHandler`, each with a `handle` function:

```swift
let exitHandlerScript = """
window.addEventListener('zoomCampaignSdk:ready', () => {
  if (window.zoomCampaignSdk) {
    window.zoomCampaignSdk.native = {
      exitHandler: { handle: function() { window.webkit.messageHandlers.zoomLiveSDKMessageHandler.postMessage('close_web_vc'); } },
      commonHandler: { handle: function(e) { window.webkit.messageHandlers.commonMessageHandler.postMessage(JSON.stringify(e)); } }
    };
  }
});
"""
```

If the SDK object is absent when the event fires, nothing is assigned.